**`max_tokens` is not a speed control**

The proper role of `max_tokens`, the Claude API's per-response token limit, is that of a backstop: a stop set above what healthy responses need. General advice on reducing latency sometimes suggests it as an output limit. Even then, it should be used only as that backstop and not adjusted up and down to tune response time. The model cannot see the limit, so it cannot pace itself to it, and with thinking on a low value can end the request before an answer exists.